**Q: I've been through the metric, workflow and conversation tools in Orion by Gravity. I believe there's also a small artifact group that includes a delete tool, plus a few standalone ones. Correct?**

That's correct. The Orion by Gravity plugin for Claude provides three artifact tools: `list_artifacts`, `get_artifact` and `delete_artifact`. Among the tools in the plugin's Claude marketplace listing, `delete_artifact` is the only one whose name begins with `delete_`.

Five more tools fall outside the metric, workflow, conversation and artifact groups:

- `list_projects`
- `search_wiki`
- `list_users`
- `list_recommendations`
- `get_company`

Three of these five start with `list_`, covering projects, users and recommendations. The remaining two are `get_company` and `search_wiki`, the latter being the only listed tool whose name starts with `search_`.